An IT administrator gave his developers a wrapper script that inserts a few flags directly after `claude` on every run. Now some developers report that the process serving sessions to their phones refuses to start, and others say the model flag they added has no effect on those sessions.

Both reports trace to flag placement in Claude Code's Remote Control server mode. A global `claude` flag passed before `remote-control`, whether typed or added by a wrapper script, is not carried over to the sessions the server creates. With some flags, such as `--verbose` or `--model`, the server still starts. With any other flag, it doesn't start.

The server's own flags belong after the command name, including a settings file (Claude Code v2.1.321 or later):

```bash
claude remote-control --settings ./team.json
```

On Team and Enterprise plans, an Owner must also have enabled Remote Control in admin settings.